**Q: Which call and parameters for JSON extraction via tools in Claude's Python SDK? Some special endpoint?**

The April 2024 Claude Cookbook recipe on extracting JSON with tool use relies on `client.messages.create`, with four arguments:

```python
response = client.messages.create(
    model=MODEL_NAME, max_tokens=4096, tools=tools, messages=[{"role": "user", "content": query}]
)
```

Here `client` is `Anthropic()` from the `anthropic` package, and `MODEL_NAME` is `"claude-haiku-5-5"`. `max_tokens` is set to 4096. `tools` is the list of tool dictionaries whose `input_schema` describes the JSON you want. `messages` holds a single user turn whose content, `query`, is the prompt string containing the input text and the instruction to use the tool. The call is identical in the summarization, entity and sentiment examples; only `tools` and `query` change.